A teammate clones the repo of a Claude-based invoice extractor and wants to see the quality results. The eval from `/claude-api build-eval` is committed, but `report.html` is ignored by git, and she can't find any script in the repo that produces it.

The lite report builder, `build-report-lite.mjs`, ships with the claude-api skill and is not part of the user's repo. She first runs any `/claude-api` command, which extracts `shared/evals/report/build-report-lite.mjs` along with the guides. Then she runs the builder with `node` on the eval's artifact directory:

```bash
R="<base directory>/shared/evals/report"
B="$R/build-report.mjs"; [ -f "$B" ] || B="$R/build-report-lite.mjs"
node "$B" .claude/hillclimb/<flow>/
```

Here `<base directory>` is the "Base directory for this skill" shown when the skill loads, and `<flow>` is the eval's flow name. The commands use the full viewer when it exists and fall back to the lite builder. The result is `.claude/hillclimb/<flow>/report.html`.